**Comparison: label blocking in Claude's Microsoft 365 connector and in the Office add-ins**

In the public beta that Anthropic announced on November 18, 2026, Claude Enterprise organizations can block Microsoft Purview sensitivity labels, and Claude won't read the content of Microsoft 365 files and email with those labels, on a best-effort basis. The block operates in two places: the Microsoft 365 connector and the add-ins, meaning Claude for Word, Excel, PowerPoint, and Outlook. Its conditions differ between them.

| | Microsoft 365 connector | Claude for Word, Excel, PowerPoint, and Outlook |
|---|---|---|
| Whom the block applies to | Everyone who uses the connector with an account from your Microsoft tenant, including people outside your Claude organization | Members who sign in with an account in your Claude organization |
| Stated limits | It checks only Word, Excel, PowerPoint, PDF, and MP4 files | If an add-in can't load your list of blocked labels, Claude may read blocked content until the list loads; Claude for Outlook can't check labels on messages in shared and delegated mailboxes |

The reach of the connector follows the Microsoft tenant, so it can extend beyond the membership of the Claude organization, while the add-ins depend on the Claude account used to sign in. Third-party platform setups have their own settings.

Some routes into Claude fall outside both columns. Files uploaded to Claude aren't checked for sensitivity labels, and neither are files that Claude Cowork reads locally.